**Q: I want Claude to group duplicate entity names and hand me back something typed, not text I have to parse. What does that call look like in Python?**

Use structured outputs: define the result shape as Pydantic models and pass it to `client.messages.parse()` as `output_format`. The Claude Cookbook knowledge graph guide does this for entity resolution with the Anthropic Python SDK and `claude-sonnet-5-5`:

```python
import anthropic
from pydantic import BaseModel

client = anthropic.Anthropic()
SYNTHESIS_MODEL = "claude-sonnet-5-5"

class Cluster(BaseModel):
    canonical: str
    aliases: list[str]

class ResolvedClusters(BaseModel):
    clusters: list[Cluster]

# prompt: your clustering instructions plus the list of entities
response = client.messages.parse(
    model=SYNTHESIS_MODEL,
    max_tokens=4096,
    messages=[{"role": "user", "content": prompt}],
    output_format=ResolvedClusters,
)
clusters = response.parsed_output.clusters
```

Each `Cluster` holds one canonical name and the aliases that map to it. The response validates against the schema and arrives as a typed Python object through `response.parsed_output`.